A developer at a freight broker has Python code that drives a browser through carrier portals. To let Claude control it, she hand-wrote a loop that reads Claude's requested action, runs it, checks the URL against a list, and pauses for a person before anything is submitted.

The Claude SDKs can take over that plumbing. Python SDK 1.12.0 and TypeScript SDK 0.132.0 add classes, in beta, for the browser use tool and the computer use tool. She subclasses one of them, here the browser class, and writes one method per tool against her own browser automation. A desktop project would subclass the computer use class instead.

The SDK then runs three things: the tool loop, the URL and file policies that she sets for the browser, and her approval callback. The automation that operates the browser remains her own code.